To confirm that each Docker Compose host of a Claude Enterprise MCP tunnel carries a current server certificate, read the expiry date host by host. For installs using a setup token or your own CA (certificate authority), that date is held in the install rather than on the tunnel's page in claude.ai. Change into the install's deployment directory and run:

```bash
sudo openssl x509 -in data/tls.crt -noout -enddate
```

The file being inspected is `data/tls.crt`.